Images and PDFs can reach Claude through the Anthropic API in two ways. One approach embeds the file's contents in the message as base64-encoded data. The other separates uploading from messaging: the file is sent up first, and messages written afterward only point to it. That second, upload-first approach is what the Files API provides.